A member who was blocked by a weekly spend limit gets a new weekly limit if the approval call names no window, since the default is whichever period blocked the member. To write the limit for a specific window instead, the caller passes one of three strings: `"daily"`, `"monthly"` or `"weekly"`. In the Claude API's beta Approve Spend Limit Increase Request endpoint, this choice is made with the optional `period` body parameter.

```json
{
  "amount": "50000",
  "period": "weekly"
}
```